**Briefing: market sizing and timing in Anthropic's Founder's Playbook**

**Scope.** In the Idea stage chapter of "The Founder's Playbook: Building an AI-Native Startup," Anthropic describes how founders can use Claude to judge the size of a market and whether they are entering it at the right moment.

**Tool.** Part of the input work goes to Claude Cowork, the surface the guide recommends for research, analysis, or a finished doc, deck, or spreadsheet built from a founder's files and systems. Its stated advantages are folder access, connectors, skills, and scheduled runs. Cowork runs on the same Claude as Chat and Claude Code; the guide says only the surrounding workspace differs. One example it gives is building a competitive landscape from a dozen vendor sites before a fundraise.

**Sizing.** Cowork can extract information and figures from dense industry reports, analyst filings, and market research documents, and those synthesized inputs become context for Claude's analysis. The recommended exercise has three parts:
- Build TAM/SAM/SOM market-size models from publicly available data and pressure-test the assumptions behind them.
- Determine whether the market is expanding, consolidating, or mature, since this shapes thinking about timing and differentiation.
- Map the buyer landscape: who holds budget, who influences decisions, and whether those are the same person.

**Timing.** For trend analysis, the playbook suggests tracking subreddits and LinkedIn groups where the problem is already being discussed, noting the exact language users choose. Founders can ask Claude for analogous markets where a similar problem was solved and extract what worked and what didn't. A final exercise asks Claude to name three external trends, regulatory, technological, or demographic, that could significantly affect the market in the next two years, and to rate each as a tailwind or a headwind for the specific hypothesis.